# Anatomy of the Google Cloud URL for Create a Memory

Create a Memory is the Claude API endpoint that adds a text document, called a memory, to a memory store. Its API path is `POST /v1/memory_stores/{memory_store_id}/memories`, and requests send the beta header `anthropic-beta: agent-memory-2026-07-22`. The endpoint is reachable through Google Cloud (Anthropic managed), where the address is longer than it is on the direct Claude API:

```
https://claude.googleapis.com/v1/projects/$ANTHROPIC_GOOGLE_CLOUD_PROJECT/locations/global/workspaces/$ANTHROPIC_GOOGLE_CLOUD_WORKSPACE_ID/invoke/v1/memory_stores/$MEMORY_STORE_ID/memories
```

The address divides into three parts.

**The host.** Traffic goes to `claude.googleapis.com`. A direct call would use `api.anthropic.com`.

**The prefix.** Next comes `/v1/projects/{project}/locations/global/workspaces/{workspace_id}/invoke`. It names the Google Cloud project through `$ANTHROPIC_GOOGLE_CLOUD_PROJECT` and the workspace through `$ANTHROPIC_GOOGLE_CLOUD_WORKSPACE_ID`. Anthropic's example request sets the location to `global`.

**The Claude API path.** After `invoke`, the ordinary path `/v1/memory_stores/{memory_store_id}/memories` follows unchanged, with the store's `memstore_...` ID filled in. The segment `/v1` therefore shows up twice in a correct URL, once at the start of the prefix and once at the start of the Claude API path.

The prefix also explains a difference among cloud platforms. Since the workspace ID already sits in the URL, Anthropic's Google Cloud example includes no `anthropic-workspace-id` header. The example for Claude Platform on AWS identifies the workspace the other way: its URL contains no workspace segment, and the ID travels in a header written as `anthropic-workspace-id: $ANTHROPIC_AWS_WORKSPACE_ID`.